Every new partner emails a museum's web developer the same question: which login service does your collections server accept? He has been pasting the address into replies by hand.

For a Model Context Protocol (MCP) server on an HTTP-based transport, clients discover this themselves from the Protected Resource Metadata (PRM) document, defined in RFC 9728. The MCP client fetches it to learn which authorization servers the MCP server trusts:

```json
{
  "resource": "https://your-server.com/mcp",
  "authorization_servers": ["https://auth.your-server.com"],
  "scopes_supported": ["mcp:tools"]
}
```

`authorization_servers` must contain at least one entry. `resource` identifies the MCP server and should be the exact URL clients connect to. The developer makes the document findable through the `resource_metadata` pointer in his 401 response's `WWW-Authenticate` header, at a well-known URI, or both.